**Q: Smallest amount I can pay to try the Claude API? And where do I pay it?**

The minimum credit purchase for the Claude API is $5 USD. You buy credits in the Claude Console, on the Billing page at `platform.claude.com/spending/billing`. Standard accounts can pay with a major credit card.

Buying credits is one way to begin, because the Claude API has no free tier and new accounts start without free credits. Before you spend the $5, check whether you have a Claude Max, Ultra, or Team plan, since those plans include monthly API credits that you can claim.